An annotator's raw notes, a provenance ID and the language of the prompt may all be known for one eval case of a Claude app. The language helps a reviewer interpret the score, as would difficulty, source or user segment. The notes and the ID are worth keeping but do not need to be on screen. The `/claude-api build-eval` row format in `results.jsonl` separates them on that basis: information needed for reading the result goes in `tags`, and the rest goes in `meta`, which is preserved and never displayed.